A person on Free, Pro, Max or Ultra who wants Claude working in their team's Slack channels can't turn that on from an individual plan. Neither can a company that uses Claude through a third-party deployment. The feature in question is Claude Tag, and it requires a Team or Enterprise plan on Anthropic's own first-party service, which can be started at claude.com/pricing.